# Code review: client setup after moving to Anthropic Python SDK v1

A pull request upgrades a service to version 1 of the Anthropic Python SDK, whose HTTP layer is `httpx2` rather than `httpx`. The module under review reads:

```python
import httpx
import anthropic
from anthropic import Anthropic, DefaultHttpxClient

client = Anthropic(
    timeout=httpx.Timeout(60.0, connect=5.0),
    http_client=DefaultHttpxClient(
        proxy="http://my.proxy.example",
        transport=httpx.HTTPTransport(local_address="0.0.0.0"),
    ),
)

def log_failure(err: anthropic.APIStatusError) -> None:
    response: httpx.Response = err.response
    print(response.status_code, response.headers.get("request-id"))
```

**Comment on `import httpx`: change required.** The `Timeout` and the `HTTPTransport` are built from the old package. In v1, every custom client, transport, timeout or limits object given to the SDK client must come from `httpx2`. The smallest edit replaces one line and leaves the constructor call untouched:

```python
import httpx2 as httpx
```

**Comment on `DefaultHttpxClient`: leave it.** This name is one of the SDK's own re-exports. It already points at `httpx2`, as do `anthropic.Timeout`, `anthropic.DefaultAsyncHttpxClient` and `anthropic.DefaultAioHttpClient`.

**Comment on `log_failure`.** The value of `err.response` is now an `httpx2` object with exactly the attributes it had before, so the `print` line is fine. The annotation must name the `httpx2` class. The aliased import takes care of that here; a module that writes `import httpx2` would spell it `response: httpx2.Response = err.response`. Any `isinstance` check against `httpx.Response`, `httpx.Request` or `httpx.Headers` from the old package needs the same switch.

**Question from the author: what if another module passes an old client directly?** Supplying an `httpx.Client` or `httpx.AsyncClient` from the old package as `http_client=` raises a `TypeError` when the SDK client is constructed, so that particular mistake shows up immediately.